**Q: I closed my Claude conversation tab in VS Code by accident! I tried the reopen shortcut and a source file came back instead. What happened?**

You ran into the exception to that shortcut. In the Claude Code VS Code extension, Reopen Closed Session is bound to `Cmd+Shift+T` on Mac and `Ctrl+Shift+T` on Windows and Linux. It brings back the Claude session tab that you closed last. When the most recently closed tab was a file, though, the shortcut reopens that file instead.

So the result depends on what you closed most recently. If the Claude tab was the last one to go, the shortcut restores the session. Getting a source file back means that a file was the last tab you closed.